# How to Hand a Task to Claude Cowork: A Recurring Report

Claude Cowork is Anthropic's knowledge work agent. This walkthrough uses a recurring report as its example, because recurring reports are one of the seven common workflows in the Claude Cowork product guide that Anthropic published on June 5, 2026. Research briefs and meeting prep are two of the others.

**1. Prepare.** Before a first task, consult the product guide, which covers setup and system requirements, the permissions model and what to try first.

**2. Describe three things.** Claude Cowork asks the user for the goal, the desired outcome and the cadence, meaning how often the work should happen. A product manager might write an illustrative request like this one:

- Goal: keep the team informed about the progress of a project.
- Desired outcome: a short written report.
- Cadence: weekly.

**3. Follow the steps.** According to Anthropic, Claude lays out the steps and then does the work, while making sure that the user is along at every step.

**4. Review the deliverable.** Anthropic says that Claude Cowork carries multi-step tasks all the way to real deliverables and includes citations back to the actual files and messages. In this example, the product manager receives the report and can follow its citations to the files and messages behind it.

**5. Look at plugins for the field.** The product guide explains how to use plugins in Claude Cowork for specific knowledge work, and it names product management and marketing as examples. The product manager in this scenario falls within one of those named fields.